Authentication, authorization, and audit for every tool call in Claude Code is what Ory advertises for its entry in the Claude plugin marketplace. Alongside those controls, the same package supplies skills that scaffold Ory projects and a local Ory instance for development. The package is called the Ory Agent Plugin, and the marketplace summarizes it as "Ory plugin for Claude Code: scaffolding skills, a local Ory instance, and authentication, authorization, and audit for every tool call."